A security engineer reviewing a proposal to let AI agents read live user sessions asks a simple question: can sensitive fields be kept out, and can an agent handle that work itself?

Subtext, session replay built for AI agents, describes its answer under the heading "Privacy built for production" in its Claude marketplace listing. It provides two kinds of support. First, there are precision tools for agents to mask or exclude sensitive fields. Second, there are agent-friendly DLP (data loss prevention) scanning tools, offered over MCP.

Both are aimed at agents, so the engineer's answer is yes on both counts according to the listing: fields can be masked or excluded, and an agent can use the tools to do it. Subtext works with Claude Code or any MCP-compatible agent.